**`--transform` with no match in a list item or stream item**

`--transform` in the `ant` CLI, the Claude API's command-line tool, reshapes output with a GJSON path. When the path runs against each item of a list or a stream and matches nothing in an item, that item prints in full and the command doesn't fail. The behavior differs from a miss against a response body, such as a single resource, where the command exits with code 1.